Every time Tomás improves the instructions that Claude Code uses to write commit messages for his game studio, he zips the folder and posts it in the team chat. Half the team forgets to download it, and two people are still running the copy from March.

Those instructions are a Claude Code skill, and the simplest way to share a skill with a team is to commit it to the repository. Tomás places the skill's folder in `.claude/skills` in the project, commits it and pushes. Anyone who clones the repo gets the skill automatically, with no extra installation. Later edits travel the same way as code: once Tomás pushes an update, each teammate receives it on their next pull.